**Q: What exactly does the "managed" in Claude Managed Agents take off my plate?**

Four pieces you would otherwise build: the agent loop, the sandbox, the tool execution layer and the runtime. Claude Managed Agents, a beta product, supplies the harness and the infrastructure for running Claude as an autonomous agent.

In return you get a fully managed environment in which Claude can read files, run commands, browse the web and run code securely. Say you want an agent that reads a project's files, looks something up online and then executes a script. You would not write the code that loops between the model and those tools. Developers who do want to write that loop, with direct access to the model, should use the Messages API instead.